An aquarium-maintenance startup needs a supplier's Claude key to work in its agent's sandbox, and the developer is drafting an email asking the supplier to approve something.

The supplier has nothing to approve. In Claude Managed Agents (beta), someone with the admin role in the session's organization (the one running the session) opens the Claude Console Security page and adds the supplier's organization ID under **Trusted organizations for sandboxes**, which holds up to 20. A new session is then required, since running sandboxes miss the change. Malicious sandbox code can send data to a trusted organization, so add only those trusted with everything in your sandboxes.

The list is unavailable, and calls must move instead, if the session's organization has HIPAA readiness on, is on Claude Platform on AWS or Claude Models on Google Cloud (Anthropic managed), or belongs to a K-12 school or district.